**Why a plugin's components can carry a different name than `claude plugin list` shows**

In Claude Code, a marketplace plugin can appear under one name in `claude plugin list` while its components are namespaced under another. Two names are in play. Namespacing and name-conflict checks both use the `name` written in the plugin's own manifest. Installing, enabling through `enabledPlugins`, naming the cache directory, and the output of `claude plugin list` all use the plugin's entry name in `marketplace.json`. When you edit a settings file to turn a marketplace plugin on or off, the entry name is the one to write.